A user message to a Claude Managed Agents (beta) session goes out after the session's event stream has been opened, not before. Events are the messages exchanged between an application and the agent. In the Anthropic Python SDK, indentation shows the order: the `send` call sits one level inside the `with` statement, and the `for` loop over `stream` follows it. The call that opens that `with` statement is `client.beta.sessions.events.stream`.

```python
task = {
    "type": "user.message",
    "content": [{"type": "text", "text": "Count the lines in a file you create"}],
}

with client.beta.sessions.events.stream(session.id) as stream:
    client.beta.sessions.events.send(session.id, events=[task])
    for event in stream:
        if event.type == "session.status_idle":
            break
```